Sofia asked for an automated review on her GitHub pull request by leaving a comment, fixed the bugs it found, and pushed again. An hour later, no second review has arrived, and she suspects something broke.

Her repository uses the Manual trigger in Code Review for Claude Code, under which reviews start only on request. A "@claude review" comment runs exactly one review. Additional pushes trigger reviews automatically only after someone comments:

```
@claude review always
```

That comment starts a review and opts the PR into push-triggered reviews, and "@claude review stop" turns them off. Sofia must post it as a top-level comment with the command at the start, have write access, and keep the PR open and out of draft. Code Review is available on Team and Enterprise plans, excluding organizations with zero data retention enabled.